**MCP Apps can delegate actions to the host**

An MCP App, an interactive interface rendered in the chat by a Model Context Protocol (MCP) host, can hand actions to that host. The host can then invoke capabilities and tools that the user has already connected, subject to user consent. The app asks for an outcome, such as "schedule this meeting", and the host routes the request through the user's existing connections. As a result, each app does not have to implement and maintain direct integrations of its own, for example with email providers.